A morning-versus-afternoon comparison of Claude API traffic is possible in tokens for a Console organization: request hourly buckets for both periods from `usage_report/messages`. Doing the same in dollars takes another source, because legacy reports never include the current day's cost. Wait until the `data_refreshed_at` value covers the earlier and the later period, and then take the dollar figures from `/analytics/cost`.